LibreOffice is the tool that the pitch-deck skill in anthropics/financial-services uses to validate PowerPoint decks, and the skill warns that it does not render PowerPoint files accurately. According to the skill, LibreOffice mangles fonts, gradients, shape positions, text wrapping and some table formatting. The validation loop still catches structural issues: missing content, broken tables and retained placeholder formatting. It cannot catch font substitution, subtle alignment shifts or gradient problems. A slide that passes visual validation in LibreOffice may therefore still have issues in Microsoft PowerPoint.